**Q: I'm about to deploy a hosted MCP server for my team. Is the MCP Local Server Security guide the right checklist for that?**

No. The Model Context Protocol (MCP) Local Server Security guide (docs version 2026-07-28) is about servers that run on a laptop or workstation controlled by you or your organization's users, typically launched over stdio. Deploying and hardening remote or hosted servers is a different topic with different controls.

The guide also leaves out protocol-level attacks, meaning those involving OAuth flows, token handling, state handle hijacking and confused deputy attacks. The MCP Authorization and Security Best Practices pages cover those. Attackers with physical access to the machine and targeted nation-state attacks are out of scope as well.